Four inputs go into a short equity research earnings preview that Claude can write for one company: the most recent earnings transcript, the competitor landscape, valuation and recent news. The finished preview is concise, at 4-5 pages. It is produced by `earnings-preview-single`, a skill that belongs to the S&P Global plugin in the Claude Marketplace.